A team running a customer-feedback tagger has collected an exported key, a browser login and some cloud settings on one workstation, and nobody knows which is being used. One teammate also proposes a deploy script that runs a status check and stops when the exit code is nonzero.

The Anthropic CLI (`ant`) answers the first question with one command:

```sh
ant auth status
```

It shows which credential source won and which profile, or stored login, is in effect. That is useful because `ant` tries credential sources in a fixed order and takes the first match.

The deploy script idea does not fit. `ant auth status` reports status only, so its exit code should not be scripted against as a health check. The team should read its output when diagnosing credentials and leave its exit code out of the deploy script's pass-or-fail logic.